**Custom tool policies and async tools for Managed Agents in Python**

Attaching a permission policy to a custom tool in Claude Managed Agents became possible through the Anthropic Python SDK on 2026-12-09, with version 2.19.0. The field on the custom tool is named `permission_policy`. That release also brought async tools to Managed Agents at two levels, the session and the deployment, and on both objects the field is called `async_tools`.